**I'm new to this and a little nervous. If I use the Popcorn plugin, I still get to sign off before anyone gets phoned, right?**

That matches how Popcorn's Claude marketplace listing describes the process. You start by telling Claude whom to call and what you need. You then approve the plan for the call, and after that your Popcorn Assistant, which is the part of Popcorn that places calls for you, makes the call. It can dial from your own number or from what Popcorn calls a "secret line." When the call is done, you get a summary of it. The order, then, is your request, your approval, the call and the summary.